**Q: What is ZDR, and who can get Claude Opus 5.6 with it?**

ZDR stands for Zero Data Retention. Anthropic's announcement says that Claude Opus 5.6 is available with ZDR for eligible enterprise customers, so the offer carries an eligibility condition and is not extended to every customer. Two routes are named. One is the Claude Platform, where the model ID is `claude-opus-5-6`. The other is through cloud platforms that have a relationship with Anthropic or its partners. The announcement introduced Claude Sonnet 5.6 as well, but its statement about Zero Data Retention names Claude Opus 5.6.